**Organization-scoped keys and the OpenAI SDK compatibility layer**

A developer calling Claude through an official OpenAI SDK should check what kind of Developer API key is in use. If it is a personal or service account key whose scope is the organization, changing the base URL, key and model name is not the whole setup. Each request sent through the Claude API's OpenAI SDK compatibility layer must also include the `anthropic-workspace-id` header. Setting it once among the client's default headers avoids adding it call by call.